**Q: Can my Azure Container Apps job just send its Microsoft Entra token straight to the Claude API as the credential?**

No. With Workload Identity Federation, the Entra token is only the first of three steps. Your job fetches the Entra token for its managed identity, exchanges it at `POST /v1/oauth/token` for a short-lived Anthropic access token (it starts with `sk-ant-oat01-`), and calls Claude with that access token.

The Anthropic SDKs take over the middle part. Supply the identity token option (`identity_token_provider` in Python), and the SDK runs both the exchange and the refresh loop. Where the option accepts a token provider, meaning code that returns an Entra token, the SDK calls that provider again for each refresh.